A buffering PSR-18 client is an HTTP client that holds the response body until it is complete. With such a client, a `foreach` loop over a stream in the Anthropic PHP SDK yields every Claude API event at once when the response finishes, rather than one by one. Two fixes exist: install Guzzle, which the SDK configures for streaming automatically when it is the discovered client, or pass a streaming-capable PSR-18 client in the `streamingTransporter` request option.

```bash
composer require "anthropic-ai/sdk" "guzzlehttp/guzzle:^7"
```